**Our web app sits behind a login and has some multi-step flows. Can the NightVision plugin from the Claude marketplace help set up a scan for something like that?**

Yes, that is the job of the NightVision plugin's Scan Configuration skill, which helps you set up DAST (Dynamic Application Security Testing) scans. For the login, it configures authentication using Playwright, headers or cookies. For complex workflows, it helps record HTTP traffic. The same skill also covers creating targets, managing projects and defining scope exclusions. You can call it directly with `/scan-configuration`, or start from a prompt such as "Set up a NightVision scan for my web app at https://myapp.com".